`BetaTelemetryDestinationTraces` is an object type in the Claude API's beta Telemetry Destinations endpoints. It holds a telemetry destination's settings for the traces that the destination receives. A telemetry destination is an OpenTelemetry destination that an organization registers with `POST /v1/organizations/telemetry_destinations`, and the API exports spans to it. A separate type, `BetaTelemetryDestinationTracesParams`, describes the same kind of settings as a create or update request sets them.